A consultant is about to reuse drug-competitor research in a client deck. He needs to know how recent it is, and whether the client's own drug can be set beside its rivals in a single table.

Both answers are in `findings.json`, the Phase 2 file of the asset-comps skill in Anthropic's anthropics/life-sciences repository. It is written and updated during the research phase and holds `researched_on`, `subject_asset`, `landscape`, `competitors`, `coverage` and `anomaly_flags`. The date field has this shape:

```json
"researched_on": "[YYYY-MM-DD, or the first and last day if enumeration and research took several]",
```

A single date appears, or two when the work spanned several days. The `subject_asset` part covers the drug being analysed, and its efficacy and safety entries use the same shape as a competitor's. That match lets the consultant line up the same fields for the client's drug and each rival.